The Patlytics connector for Claude offers both a semantic patent search and a patent lookup. Its semantic search can be anchored to a reference patent, though the anchor is optional and the search also works without one. Its lookup returns two things for a patent: the bibliographic data and the full claims. Like the connector's other tools, both are read-only.